`name` is the required string in each entry of the `only.tools` and `except.tools` lists under `web_fetch.url_sources.client_tool_results`, part of the Anthropic Terraform provider's `anthropic_beta_agent` resource for Claude Managed Agents. Those lists pick the custom tools whose results do or do not contribute URLs that web_fetch may fetch, and `name` gives the tool's name. The comparison is exact, so upper and lower case letters are different. With the placeholder custom tool below, "My_Tool" would not match "my_tool":

```terraform
client_tool_results = {
  only = { tools = [{ name = "my_tool" }] }
}
```